**Checklist of global registrations for Anthropic TypeScript SDK tracing**

*Reviewing a PR that only calls `trace.setGlobalTracerProvider`. Complete OpenTelemetry setup for Claude calls, or is something missing?*

Two calls are missing. A full setup for the Anthropic TypeScript SDK registers three things globally through `@opentelemetry/api`: the tracer provider, a context manager (which lets SDK spans nest under yours) and a propagator (which the SDK uses to send trace headers).

```typescript
trace.setGlobalTracerProvider(provider);
context.setGlobalContextManager(new AsyncLocalStorageContextManager());
propagation.setGlobalPropagator(
  new CompositePropagator({
    propagators: [new W3CTraceContextPropagator(), new W3CBaggagePropagator()],
  }),
);
```

Here `provider` is a `TracerProvider` from `@opentelemetry/sdk-trace`. Check the ordering in the PR too: the tracer provider must be registered before the first SDK call that you want traced.